**If two Claude Code mods both hook `tool.call`, which one gets it first, and can the second one hide the event from the first?**

It can't. In Claude Code, all mod hooks (event handlers) on the same event form a single middleware chain. When a mod calls `next`, it invokes the following mod's hook, and the final `next` in the chain hands off to Claude Code's own behavior.

The first mod is the outermost layer. It sees the event before any other mod does and sees the result after all of them. It also controls whether the rest run at all, since returning without calling `next` ends the chain there. A mod further down has no way to keep an earlier mod from seeing the event.